**Q: What do I actually walk away with after lesson 1 of Claude Academy's "AI Fluency for builders"?**

The first lesson, "Welcome to AI Fluency for builders", sets three outcomes. By the end, you should be able to:

1. Define AI Fluency and explain how it applies to your role as a builder.
2. Build a reusable brief that gives AI your values, constraints and context.
3. Decide if, when and where to delegate to AI in the builder process.

The second outcome produces something concrete. The lesson's exercise has you write a "builder brief", a context document that you give AI at the start of any project.